**Close-out notes, maintenance history and photos compared**

The breakdown-diagnosis skill in Anthropic's Claude for Manufacturing plugin reads several kinds of evidence about a stopped machine. Three of them are compared here, each with its own reading rules.

| | Close-out notes | Maintenance history | Photos |
|---|---|---|---|
| What it is | Prose a technician writes on closing a maintenance work order | What broke before, what fixed it, what was recently replaced | Pictures technicians take of what they see |
| How it is read | Symptom similarity first, then recency | Recency and symptom similarity together | Describe what is visible |
| When it is weak | Search sibling assets of the same model after the failed asset | For a new asset with no history, fall back to the manual and same-model siblings, and state which was used | Never assert a diagnosis from an unclear image |

Notes rank highest. The skill's reference file calls them the highest-value input in the plugin, arguing that they are written by the person whose hands were on the machine, form the plant's most honest record, can pack a diagnosis, a repair and a recurring root cause into one sentence, and have never been aggregated by anyone.

The weighting rules differ for stated reasons. With notes, a two-year-old description of the exact symptom is worth more than last month's generic entry, and a new or thinly documented machine is no dead end because the same model elsewhere has a record. With history, recency carries equal standing because a part replaced last week may be the cause of this week's failure or may have been installed wrong.

Photos are read for visible damage, leaks, scoring, discolouration and wear patterns; for part numbers on the failed component, which shorten the repair; and for display readings and fault codes on the machine's own panel.